# Questions and answers for automating the Claude API's beta Organization endpoints

**Will an Admin API key work for managing service accounts in a workspace?**
No. The five service account workspace member endpoints reject Admin API keys and require an OAuth access token with the `org:admin` scope, obtained from `ant auth login --scope org:admin` or from a workload identity federation rule. They are List (`GET`) and Create (`POST`) on `/v1/organizations/workspaces/{workspace_id}/service_accounts`, plus Get (`GET`), Update (`POST`) and Delete (`DELETE`) on `/v1/organizations/workspaces/{workspace_id}/service_accounts/{service_account_id}`.

**Which calls create, change and archive a workspace?**
Create Workspace is `POST /v1/organizations/workspaces`, Update Workspace is `POST /v1/organizations/workspaces/{workspace_id}`, and Archive Workspace is `POST /v1/organizations/workspaces/{workspace_id}/archive`. For reading, `GET /v1/organizations/workspaces` lists workspaces and `GET /v1/organizations/workspaces/{workspace_id}` gets one.

**Where can a script see the organization's Messages API rate limits?**
They come from List Organization Rate Limits, at `GET /v1/organizations/rate_limits`.

**If a script changes one region's bucket for a Google Cloud project, must it resend every other region?**
It does not have to. A project's data controls concern its encryption keys and storage buckets for Claude on Google Cloud's Agent Platform. Update Google-Managed Project Data Controls turns a control on or off, or changes the key or bucket set for a region, and the controls and regions omitted from the request keep their current state:

```
POST /v1/organizations/providers/google/projects/{project_number}/data_controls
```